Claude Models on Google Cloud (Anthropic managed) holds user profiles in your organization on that platform. Calls that create them authenticate with Google Cloud credentials, not with an API key. Two routes are available for making those calls: the latest version of the SDK client for Claude Models on Google Cloud (Anthropic managed), or the organization-level base URL. A profile's ID is then used to attribute requests to an end customer.